**I've shipped a few agents in Python and want specifics. What exactly do the Agent SDK Dev verification agents inspect, and does all of it apply to my language?**

The verification agents in the Agent SDK Dev plugin, which review applications built on the Claude Agent SDK, check seven items:

- SDK installation
- Environment setup
- Correct usage patterns
- Type safety (TypeScript)
- Import structures
- Error handling
- Documentation

One item carries a language condition: the type safety check is marked as being for TypeScript. The other six are listed without a language qualifier, and the plugin itself supports both TypeScript and Python. You start the checks by asking Claude to "Verify my Agent SDK application".